A Go chat relay for an esports league sends player questions to a Claude agent and sorts the events that come back. Both directions name long constants that vanished in the upgrade, and the developer fears that dropping the field will send an incomplete request.

In v2 of the Claude API Go SDK (API version `2026-10-21`), a required `Type` field with a single possible value marshals as that value when left out, so the request simply omits it. On the response side, the code compares with the string instead of the removed enum constant. With the beta types:

```go
// Request
anthropic.BetaManagedAgentsTextBlockParam{
	Text: "Hello Claude!",
}

// Response
switch event.Type {
case "agent.message":
}
```

The deleted request line was `Type: anthropic.BetaManagedAgentsTextBlockTypeText,`.